**Using Claude Fable 5.2 under a Legacy ZDR arrangement**

*Our organization is on a legacy zero data retention arrangement with Anthropic. I expected it to cover new models automatically. Does it include Claude Fable 5.2?*

Not by default. Claude Fable 5.2 and Claude Mythos 5.2 require 30-day data retention, and they are unavailable under legacy zero data retention (Legacy ZDR) arrangements unless Anthropic has expressly authorized it.

An organization with Legacy ZDR has two paths forward. One is to contact its Anthropic account team. The other is to configure retention at the level of individual workspaces, so that a workspace calling `claude-fable-5-2` or `claude-mythos-5-2` has the required 30-day retention.